**Q: Claude Code Migration Kit, feasibility step: which decisions does it have to commit to?**

Three calls about the repository, in addition to the closing verdict. `prompts/00-feasibility.md` in Anthropic's Claude Code Migration Kit asks Claude to decide:

1. Whether the language migration is structure-preserving or a redesign.
2. What verification costs.
3. Whether the tests survive.

Each call has to finish with one committed line that names the files that forced it. The prompt states the rule bluntly: "a call without file paths is no call." An answer such as "probably a redesign", given with no paths, would therefore not count as a call, because it does not point at the files in the repository that drove the decision.